# Worked Example: Reading Errors in a Zoom Cobrowse Pilot

A developer is piloting the Zoom Cobrowse SDK, which lets agents co-browse a site with a customer, and uses the `zoom-cobrowse-sdk` skill from the partner-built Zoom plugin in anthropics/knowledge-work-plugins as a reference.

**Setup.** Following the skill's two roles pattern, the developer treats the site visitor as the customer (`role_type=1`) and each support staff member as an agent (`role_type=2`). The skill's settings reference lists five initialization settings to review: `allowAgentAnnotation`, `allowCustomerAnnotation`, `piiMask`, `remoteAssist` and `multiTabSessionPersistence`.

**First failure: 2001.** The developer checks the broad group first. The skill assigns 1001-1017 to session errors, 2001 to token errors and 9999 to service errors, so this one concerns the token. The skill warns of a common mistake worth ruling out: putting the API Key in the JWT `app_key` claim, where the SDK Key belongs.

**Second failure: 1013.** This number is in the session range, so the developer narrows it by cause. The skill's session limit errors are 1002, 1004, 1012, 1013 and 1015. Code 1013 is `SESSION_AGENT_COUNT_LIMIT`, and a session allows 5 agents; a sixth tester had tried to join.

**Third failure: 1008.** PIN code errors are 1006, 1008, 1009 and 1010. Code 1008 is `SESSION_PIN_INVALID_FORMAT`, tied to a maximum PIN length of 10 characters, and the PIN in the test had 12.

The pilot never produced 1001, 1011 or 1016, the three codes that the skill reserves for session start and join failures.